**Do and don't: team rules for Claude API code in Java**

These rules apply to code that uses the Anthropic Java SDK (`com.anthropic:anthropic-java`).

**Do** name a model with a typed constant such as `Model.CLAUDE_OPUS_5` when one exists, because constants bring auto-complete and deprecation warnings. **Don't** treat `.model("some-new-model")` as the normal style. That `String` overload, which builder methods for enum-like types often provide, calls `Model.of("some-new-model")` for you. It is mainly a bridge for an undocumented or not yet supported value while an SDK release is pending.

**Do** read the full package name of `MessageCreateParams`. Beta calls, which use features offered before general release, take `com.anthropic.models.beta.messages.MessageCreateParams` and return `com.anthropic.models.beta.messages.BetaMessage`. **Don't** confuse that builder class with `com.anthropic.models.messages.MessageCreateParams`, which belongs to non-beta requests.

**Do** match an undocumented request parameter to the method for its location: `putAdditionalBodyProperty` for the body, `putAdditionalHeader` for headers, `putAdditionalQueryParam` for the query string. **Don't** drop the SDK over one untyped parameter, since it supports undocumented and not yet supported parts of the API.

**Do** plan a major SDK upgrade when the application needs a newer API version. Requests use the API version that was current when the SDK's major version was released, and 3.0.0 was the first release on `2026-10-21`. **Don't** expect a minor bump within the same major version to change the API version.

**Do** register an OpenTelemetry tracer provider in any application whose Claude API calls should be traced. With a provider registered, the SDK emits a span, a trace record of one operation, for each request that it sends. **Don't** skip the registration, because it is the condition for those spans.